**Some refusals have a code to match and some don't**

Linked billing `401` and `503` errors on the Claude API's `/v1/messages` endpoint arrive without an error code, which leaves the HTTP status and `error.type` as the values to match. Other refusals in this Claude Platform OAuth beta feature nest a specific code inside the error object:

```json
{"type": "error", "error": {"type": "billing_error", "message": "...", "details": {"error_code": "linked_organization_spend_limit_reached"}}}
```

For your logs, take the ID from the `request-id` header. For branching on the cause, read the nested field, whose full path is `error.details.error_code`.